The head of a life sciences research group will not let his team rely on regulatory information until he knows where it comes from and whether people have selected it. A colleague has suggested a Claude connector, and he wants to know what content stands behind it.

The connector in question is Cortellis Regulatory Intelligence, by Insira, which its Claude marketplace listing also calls the Cortellis Regulatory MCP. What it connects Claude to is Insira's global regulatory content. The listing describes that content as "trusted, human-curated", which addresses his question about whether people curate the material. That description is the listing's own claim about Insira's content.

His team would find the connector in the marketplace on claude.com, where the Cortellis Regulatory Intelligence page offers an "Add to Claude" link.